**Traffic from the device's address, with no matching process**

An agency's security team on Claude for Government may see traffic leaving from a workstation's own IP address while endpoint security software on that workstation shows no process for the command Claude ran in Cowork or Chat. Both observations fit the design. Such commands execute in the Claude Desktop sandbox, a local virtual machine that shares the device's outgoing address and whose internal processes are invisible to the device's endpoint tools.